Delta shedding is what makes live previews in Claude Managed Agents (beta) a best-effort feature. Under load, the server may stop sending `event_delta` events, the incremental pieces of assistant text, for a given event. The client keeps a contiguous prefix of the text and gets no further deltas for that event. Shedding does not affect the buffered `agent.message`, which still arrives complete after the model request finishes. An accumulated preview must never be treated as final, so the client replaces it with the buffered message's content.